At a retail chain, a data engineer maintains a nightly job that copies Claude token counts from application logs into a report. The company uses both Databricks and Snowflake, and he wants the usage of its product-description generator visible in one of them without that script.

Both are partner platforms for OpenTelemetry tracing from the Claude API and the Anthropic SDK. Databricks is a unified AI control plane for observability and evaluation. Snowflake is an agentic control plane with built-in observability and governance. Either can receive Claude traces, the full records of individual requests, over the OpenTelemetry Protocol (OTLP).

SDK tracing and API tracing both include token usage, and both cover Messages API and Message Batches API requests. He can register a tracer provider in code, or ask someone with the Admin permission to add a destination in the Claude Console or with the Admin API.